**I run a small finance team, and I assumed the Brex connection for Claude was only meant for people like us in finance. Is that right, or would regular employees get anything out of it?**

That assumption covers only half of it. According to the Brex listing in the Claude marketplace, connecting Brex to Claude serves both groups. For finance teams, Brex says the connection supports monitoring compliance and running what it calls "powerful queries". For employees, it describes three things: personalized memo guidance, answers about policy, and status updates. The tool list for the Brex integration includes names such as list_my_expenses, list_my_cards and get_expense_policy. The benefits for both groups are the listing's own claims about the product.